Tomás maintains a billing service inside a larger repository. The top folder has team-wide instructions for Claude Code, and he wants to add a few for his own folder. Worried that a second file would replace the first, he began copying every team rule into his folder's file.

He can delete the copies. Claude Code does not let one CLAUDE.md file, its markdown file of persistent instructions, override another. Every CLAUDE.md it discovers is concatenated into Claude's context, so the team file and his file are both present.

The order runs from the highest directory down to the working directory. When Tomás launches Claude Code in the billing folder, the repository-level instructions come first and his billing instructions are read last. He should still avoid contradicting the team file, since Claude may pick arbitrarily between two conflicting instructions.